Elena trains colleagues on new tools at a software agency. Her team is used to grouping chats and reference files together in Claude, and they are asking why the newer version has them talk to Claude in one long conversation. She wants Anthropic's own reasoning for her briefing.

The place to find it is Anthropic's launch announcement for the redesigned Projects, titled "Projects redesigned: from folder to conversation", at https://claude.com/blog/projects-redesigned. It explains the thinking behind making a project a conversation with Claude.

Her briefing can separate the two kinds. Classic projects, the earlier kind in claude.ai chat and Cowork, group conversations and reference files but have no threads. A redesigned project is one ongoing conversation where Claude coordinates related work and starts a thread for each task. It is in public beta on Pro, Max, Ultra, Team, and Enterprise plans.